Sales reps using an email-outreach tool watch a preview pane while Claude fills in a "create draft" tool call whose argument is the full message body. The developer wants those arguments to reach the pane with as little delay as possible, so reps can start reading sooner.

Fine-grained tool streaming is the Claude Platform feature aimed at this. It streams a tool's input JSON without buffering it on the server, which lowers latency. In a Messages API stream, tool input arrives in fragments as `input_json_delta` deltas; this one comes from a web search call:

```sse
event: content_block_delta
data: {"type":"content_block_delta","index":1,"delta":{"type":"input_json_delta","partial_json":"{\"query"}}
```

Each `partial_json` value is only a piece of the final JSON. If the connection drops partway through the call, the preview should be cleared, because tool use blocks cannot be partially recovered.